Textboxes, tables and charts added to a slide can overlap a template's placeholders, such as titles, footers and source lines, unless they are kept within known limits. Those limits are a left margin, a top edge under the subtitle placeholder, a width, and a height that stops before the footer; 4-quadrant layouts also need coordinates for two columns and two rows. Skills produced by ppt-template-creator, in Anthropic's anthropics/financial-services GitHub repository, record these values under the heading Content Area Boundaries.